Code Review, a plugin that automates pull request review using multiple specialized agents and confidence-based scoring, has a listing in the Claude marketplace on claude.com. That listing showed an install count of 438,525. The number appeared in the listing's "Installs" field, alongside a link for viewing the plugin's code.